**Sending Azure AI Foundry traffic through your own gateway**

An organization that runs its own gateway or proxy may want Claude Desktop's Chat, Cowork, and Code requests to go there, not to the Azure AI Foundry resource's endpoint. Third-party (3P) deployments gained that option on 2026-09-15 with v2.110.0. An administrator who already sets `ANTHROPIC_FOUNDRY_BASE_URL` for Claude Code can use the identical value in the desktop setting, which is called `inferenceFoundryBaseUrl`.